The beta header `anthropic-beta: webhooks-2026-10-07` is mandatory on every request to the Claude API's Delete Organization Webhook Endpoint method (`DELETE /v1/organizations/webhooks/{webhook_endpoint_id}`). When the header is left off, the response is `404`, exactly as if this API did not exist. Sending the header is not enough by itself: Anthropic also has to turn organization webhook endpoints on for the organization, and the beta is not available to organizations with HIPAA readiness enabled.